**Decision guide: which skill fits the request?**

The AI Agents for GoHighLevel plugin from MakeBox, found in the Claude plugin marketplace, ships with eight skills: `create-ai-agent`, `more-gohighlevel-tools`, `review-agent-answers`, `set-agent-actions`, `set-agent-hours`, `show-ai-agents`, `switch-agent-mode` and `write-agent-instructions`. One way to choose among them is to ask first whether the request concerns an AI agent at all.

**If the request is about something other than AI agents,** choose `more-gohighlevel-tools`. This skill reads or changes any other part of GoHighLevel and shows everything MakeBox can do there. It is meant for cases where no other installed skill fits. The territory is large: the plugin's listing says that all MakeBox tools for GoHighLevel are available, amounting to more than 700 actions for contacts, conversations, calendars, deals, workflows, invoices, emails, social posts and more.

**If the request is about the quality of an agent's replies,** choose `review-agent-answers`. For an agent already talking to customers, it checks how the agent really answers and finds replies that are wrong, invented or unhelpful, along with their cause. For an agent not yet launched, it runs a test using sample questions.

**If the request is to build, configure, list or switch an agent,** one of the remaining six skills applies. Their names point to the job: creating an agent, setting actions, setting hours, showing agents, switching mode and writing instructions.